**Attributes of `items` in `anthropic_beta_deployments`**

`items` is the read-only list returned by the `anthropic_beta_deployments` data source of the Anthropic Terraform provider, with one entry per Claude Managed Agents deployment. Each entry has 17 read-only attributes: `agent`, `archived_at`, `async_tools`, `budget`, `created_at`, `description`, `environment_id`, `id`, `initial_events`, `metadata`, `name`, `paused_reason`, `resources`, `schedule`, `status`, `updated_at` and `vault_ids`.

```hcl
data "anthropic_beta_deployments" "all" {}

output "names" {
  value = data.anthropic_beta_deployments.all.items[*].name
}
```